Two administrators at a university research lab both edit the approved network addresses for the lab's Claude API organization. Hana fetched the list before lunch, Okafor changed it while she was away, and her afternoon update now fails with HTTP status 409.

The response from the beta Replace IP Allowlist endpoint, `POST /v1/organizations/ip_allowlist`, explains the conflict:

```
error_code: "ip_allowlist_version_mismatch"
```

This error means the IP allowlist has changed since `ip_ranges_version` was read. Hana's write was rejected and nothing from it was saved. The fix is to read the list again, which she does with `GET /v1/organizations/ip_allowlist`, and then rebuild her change from the current list. Starting fresh matters because a replace request removes any range it leaves out, which could otherwise drop Okafor's additions.